**Questions and answers about `/demand-intake`**

*Does this skill write the letter?*
No. In the litigation-legal plugin of Anthropic's claude-for-legal repository, `/demand-intake` collects the parties, facts, basis, leverage, BATNA and privilege filters, and saves them in a structured `intake.md`. The demand-draft skill reads that file. BATNA means the best alternative to a negotiated agreement.

*Why spend time on intake at all?*
The skill's position is that pre-writing is where the value is. A careless letter skips leverage, BATNA, downside tolerance, privilege filters and the question of who the actual audience is, and the skill considers a letter sent without that thinking to be worse than sending none.

*Why does it ask for dates?*
When the skill asks what happened and when, its reason is that dates matter for statutes of limitations and notice periods. It also asks what evidence exists.

*Should documents be shared?*
The skill invites the user to supply the underlying contract, correspondence or evidence, and says the draft will be materially sharper for it. File paths work.

*Are finished citations required?*
They are not. The intake asks for the contract provisions, the governing law (jurisdiction and choice-of-law clause) and the statutes or rules relied on, but placeholders will do because the draft flags `[CITE:___]` in any case.

*Is every demand marked "without prejudice"?*
The skill says otherwise. Settlement communications need a "without prejudice" or "without prejudice save as to costs" marking, whereas assertions of claim often don't. Since jurisdiction matters, its instruction is to ask when unsure.